**How do I resume a cut-off answer on Claude Sonnet 5.6 without prefill?**

Put the continuation request in the user message. Prefill means ending the conversation with a partly written assistant turn, and Claude Sonnet 5.6 returns a 400 error for it in the Messages API. Quote the interrupted text in a user message instead, with wording such as:

```text
Your previous response was interrupted and ended with `[previous_response]`. Continue from where you left off.
```

Substitute the interrupted text for `[previous_response]`. Context reminders move the same way: if your code on Claude Sonnet 4.5, Sonnet 4 or Haiku 4.5 slipped them into a prefilled assistant turn, place them in the user turn on Claude Sonnet 5.6.